**All my fields are private with getters, bean style. What will the Claude Java SDK call the properties in my structured outputs schema? Also, one of my getters doesn't follow the usual naming.**

The getter supplies the name. When the Claude Java SDK derives the JSON schema that Claude's response follows, a `private` field paired with a `public` getter gets a property named after that getter. A field `myValue` exposed by `getMyValue()` becomes the property `"myValue"`:

```java
static class Holder {
    private String myValue;

    public String getMyValue() {
        return myValue;
    }
}
```

For the getter with an unconventional name, put Jackson's `@JsonProperty` annotation on the method. Without departing from the `getMyValue()` pattern you need no annotation; `@JsonProperty` is what lets you use a method name outside it.